A third-party (3P) Claude Desktop deployment that reached Amazon Bedrock or Vertex AI through a base URL on Amazon's or Google's own host, a VPC endpoint for example, got Claude Code's tool search and the other experimental betas switched on with v19.56994.1 on 2026-12-22. Setups with no base URL already worked this way. Bedrock users gained shorter long pauses as well. Admins who prefer the betas off set `toolSearchEnabled` to `false`.